# scArches and `transfer_labels` compared

Two routes to scANVI label transfer, meaning the prediction of cell types in unannotated query data from an annotated reference, appear in the label transfer reference of the scvi-tools skill in Anthropic's bio-research plugin (knowledge-work-plugins repository). One is the scArches example, listed as the third workflow option. The other is the `transfer_labels` pipeline function. Their main difference lies in where the reference model comes from.

| | scArches example | `transfer_labels` |
|---|---|---|
| Reference model | Loaded from `"reference_model/"` | Trained inside the function |
| Step before mapping | `scanvi_ref.freeze_layers()` | scVI training, then scANVI training |
| Query `max_epochs` | 200 | 100 |
| Query `plan_kwargs` | `{"weight_decay": 0.0}` | `{"weight_decay": 0.0}` |

scArches is meant for incremental updates: an existing reference model is extended with query data and is not retrained from scratch. The example opens with `scanvi_ref = scvi.model.SCANVI.load("reference_model/")` and follows with `scanvi_ref.freeze_layers()`, described as "surgery" to prepare for query integration. Training afterwards covers only the query-specific parameters, through `scanvi_query.train(max_epochs=200, plan_kwargs={"weight_decay": 0.0})`.

By contrast, `transfer_labels` builds its reference model in two stages. An scVI model with `n_latent=30` is trained with `max_epochs=200`. A scANVI model is derived from it by `scvi.model.SCANVI.from_scvi_model(scvi_ref, labels_key=cell_type_key, unlabeled_category="Unknown")` and trained for up to 50 epochs. The query model later trains with `max_epochs=100`.

The mapping itself is identical in both routes:

```python
scvi.model.SCANVI.prepare_query_anndata(adata_query, scanvi_ref)
scanvi_query = scvi.model.SCANVI.load_query_data(adata_query, scanvi_ref)
```